Some trial activities happen at a particular visit while others run continuously, and the visit table distinguishes them. Concomitant medications and AE (adverse event) assessment, being continuous, are marked `X---X`; a performed procedure gets a single `X`; and footnote references take the form `^a^`, `^b^`, `^c^`. Claude uses this notation in the Schedule of Activities defined by Anthropic's clinical-trial-protocol skill in the anthropics/healthcare GitHub repository.